# Reference card: Jackson and Swagger annotations for Claude Java SDK structured outputs

Two annotation libraries influence the JSON schema that the Claude Java SDK builds from a class for structured outputs. Jackson Databind controls descriptions and membership, and Swagger Core (OpenAPI 3) supplies constraints tied to a type.

| Goal | Annotation | Library |
| --- | --- | --- |
| Describe a class | `@JsonClassDescription` | Jackson |
| Describe a field or getter method | `@JsonPropertyDescription` | Jackson |
| Leave out a `public` field or getter | `@JsonIgnore` | Jackson |
| Bring in a non-`public` field or getter | `@JsonProperty` | Jackson |
| Constrain a value, for example its format | `@Schema` | Swagger |
| Constrain an array, for example its minimum size | `@ArraySchema` | Swagger |

The Jackson annotations are imported from `com.fasterxml.jackson.annotation` and the Swagger ones from `io.swagger.v3.oas.annotations.media`. One class can use both sets:

```java
import com.fasterxml.jackson.annotation.JsonClassDescription;
import com.fasterxml.jackson.annotation.JsonIgnore;
import com.fasterxml.jackson.annotation.JsonPropertyDescription;
import io.swagger.v3.oas.annotations.media.ArraySchema;
import io.swagger.v3.oas.annotations.media.Schema;

@JsonClassDescription("One magazine article")
static class Article {

    @ArraySchema(minItems = 1)
    public List<String> authors;

    @JsonPropertyDescription("The day the article appeared")
    @Schema(format = "date")
    public String publicationDate;

    @JsonIgnore
    public int pageCount;
}
```

Here `authors` must contain at least one entry, `publicationDate` has a description and the `date` format, and `pageCount` is missing from the schema despite being `public`.

The two annotations on `publicationDate` do not conflict, since one sets the description and the other sets the format. A conflict arises only when both libraries target the same schema field, and then Jackson takes precedence over Swagger.